A print shop owns presses in its production area and laptops in its sales office, and Kwame, the staff accountant, has to record each month's share of their cost being used up. He is unsure which accounts to touch and whether to split the charge. According to the journal-entry-prep skill in the Finance & Accounting plugin of Anthropic's knowledge-work-plugins repository, this is periodic depreciation, booked for both tangible and intangible assets. The typical entry debits depreciation/amortization expense, by department or cost center, and credits accumulated depreciation/amortization. Kwame would therefore assign the charge for the presses to production and the charge for the laptops to sales on the debit side, with the credit going to accumulated depreciation. An intangible asset follows the same pattern. The skill asks that a qualified financial professional review entries before posting, since it does not provide financial advice.